Requires review is one of three settings, alongside Open and Off, that organization owners can choose in admin settings on claude.ai for publishing to the organization's library in Claude. Under Requires review, members' requests to publish a skill or plugin go to one queue, according to Anthropic's changelog.